**When you have to write your own Managed Agents worker**

Running tools on your own infrastructure with Claude Managed Agents (beta) normally means starting a ready-made worker: `ant beta:worker` from the CLI, or a helper from the Python, TypeScript or Go SDK. None of them supports Claude Models on Google Cloud (Anthropic managed). A `self_hosted` environment still works on that platform with custom worker code, and the API surface that code calls directly is the set of Environments Work endpoints.